Testing Claude API calls on your own computer and running them in an automated pipeline call for different authentication methods. During local development, the recommended method is to sign in with `ant`, the command-line interface for Claude Platform. The recommendation changes when the code executes in a CI (continuous integration) system, or on a server with an identity provider. In those two environments, set up Workload Identity Federation instead of relying on a CLI sign-in.